Priya is a backend developer at a retail company. Her team switches new features on for some customers and not others, and it runs tests that compare two versions of a page. She spends her day in Claude Code and wants to handle this work there.

The Confidence plugin, listed in the Claude plugin marketplace, covers that need. It gives access to Spotify Confidence feature flags, experiments, A/B testing and migration tools directly from Claude Code. A feature flag is a switch that controls whether a feature is on, and an A/B test compares two variants. With the plugin, Priya can manage all of these from her editor. She can ask Claude in ordinary words, for example "list all active flags", or she can use the plugin's slash commands for migrations from other platforms.